The report summary in Claude for Manufacturing is the roughly 150-word reply sent when a full report page has been written. It contains no tables, logs or methods, since those belong on the page. Each number it gives must be one that the page prints. An exception or a decision is stated as the thing and its number, and the explanation stays on the page.